When another account signs in on the same browser, open Claude for Government Admin Console tabs began reloading as of release 2026.12.07.1. That release also protected text entered before a session expired: signing in happened in a new tab, leaving the original page and its typed content in place. The option on the expired-session message that did this was **Sign in again**.